**Q: My Code session hit the token limit last night, I walked away, and this morning it had carried on working. How did that happen?**

Claude Desktop on 3P can resume it for you. In version 20.10192.0 or later, a local Code session, or one on an SSH host, that the `inferenceMaxTokensPerWindow` token budget stopped can continue by itself when the next budget window starts. Claude Desktop sends the session a message that asks Claude to continue, even while nobody is at the device, and the session keeps its permission mode.

The new tokens count toward the new window. Claude Desktop doesn't continue the session if the next window starts more than 24 hours later.